Helen manages facilities for a federal office and wants her conversations from Claude for Government Web available in Claude Desktop. With the app up to date and signed in under the same work email she used on the web, she runs the import:

1. Open Settings, then Import and export, and select Import.
2. Select Sign in to Claude for Government Web, then Sign in. Claude shows a one-time code and opens a browser tab.
3. In that tab, enter the code and approve the request, using the work account if asked to sign in.
4. Back in Claude, check that the email shown is hers, select Fetch export, and wait for the download.
5. Select Continue, review what will be added, and select Import.
6. Read the dialog's report of what came over and select Done.

Projects that other people shared with her are not included.